**Claude Fable 5.2 has a rate limit of its own**

Claude Fable 5.2 is rate limited independently of the two versions before it. Claude Fable 5.1 and Claude Fable 5 draw on one shared limit, and Claude Fable 5.2 is not part of it. Look up your rate limits ahead of shipping this Python change to production traffic:

```python
model = "claude-fable-5"  # Before
model = "claude-fable-5-2"  # After
```